**Q: What is Jetpost? I saw the name while browsing Claude plugins.**

Jetpost is a plugin listed in the Claude marketplace on claude.com. Its listing describes it as "a shared inbox for you, your team, and your AI," and its tagline is "Pass notes between your agents." By the listing's account, the plugin lets Claude talk to other assistants such as ChatGPT, Grok and Muse, and send emails directly from the chat. It is also presented as a way to collaborate in docs, hand off work, and share memory and context. The marketplace page has an "Add to Claude" button for the plugin.